# Pairing session: finding and correcting a profile's organization

Tomás and Ines are working with the `ant` CLI, the command-line tool for the Claude API. Tomás belongs to two Claude Console organizations and suspects that one of his profiles, the named settings under which `ant` stores a sign-in, points at the wrong one.

**Ines:** Look before you edit. What profiles exist?

```bash
ant profile list
```

**Tomás:** The one I care about is `client-a`. How do I read only that one?

**Ines:** Use `get` and name it.

```bash
ant profile get --profile client-a
```

**Tomás:** Do I need the flag?

**Ines:** `--profile` chooses which profile `get` or `set` acts on. A command that names no profile uses the active one, which is `default` until you make another active.

**Tomás:** It's the wrong organization. Is that editable?

**Ines:** Yes, `organization_id` is a writable key, and so are `scope` and `client_id`. The pattern is `ant profile set <key> <value> --profile <name>`. With the organization's ID in a shell variable:

```bash
ant profile set organization_id "$ORG_ID" --profile client-a
```

**Tomás:** And the workspace follows the same pattern?

```bash
ant profile set workspace_id wrkspc_01... --profile client-a
```

**Ines:** It does, but credentials you already hold aren't affected by that workspace edit. After changing a profile's organization or workspace, sign in again with `ant auth login --profile client-a`.